Meeting notes can become Jira tickets, and a specification document can become an organized backlog with a proper Epic hierarchy, meaning an Epic with child tickets under it. These two conversions are examples of the workflows automated by a Claude marketplace plugin that joins Claude Code to Atlassian Cloud. The plugin is listed as Atlassian MCP.